Workload Identity Federation, interactive OAuth and auth profiles were added to the Anthropic Ruby SDK's client in version 1.37.0, released on 2026-05-04. That version also added support for setting headers through the environment. The next day, 2026-05-05, version 1.38.0 allowed targeting a workspace for the OIDC (OpenID Connect) federation token exchange.